**`inference.model_fallback` in self-hosted Claude Managed Agents**

`inference.model_fallback` controls whether another Claude model may answer a request that a safety classifier declines. Set it to `false` and apply the change, and the self-hosted Claude Managed Agents server allows only the models that your agents name. From then on, a declined request ends the turn with a refusal, which matches the behavior on every provider other than `anthropic`. The `anthropic` provider is the only one that accepts this setting, so delete it before switching providers.